**Handling `"reload"` and `example.com` as navigation inputs**

Neither `"reload"` nor `example.com` carries a scheme, yet both are legitimate forms of input when Claude steers a browser. The first is a history keyword, as are `"back"` and `"forward"`, and should be accepted as such. The second should be interpreted as `https://example.com`. Both cases are resolved before the scheme check that permits only `http` and `https`. If the load is redirected, the new host gets tested against the domain allowlist again. All of this is the responsibility of the `navigate` handler you write for the browser use tool (`browser_toolset_20260801`) on the Claude API.